Reviewing proposed prompt changes for a campsite booking assistant on the Claude API means opening the eval report, switching tabs, scrolling to a case, then picking the right round and repeat. The developer does this a dozen times per review.

A hill-climbing report supports a deep link that opens one exact transcript with a single click:

```
report.html#tab=transcript&ex=<case_id>&cmp=<vN>&rrep=<k>
```

`ex` takes the case id, `cmp` the variant and `rrep` the rep number, so `report.html#tab=transcript&ex=site_07&cmp=v3&rrep=2` points to rep 2 of case `site_07` in `v3`. The developer tells the analyzer subagent, which proposes each round's change from train-split traces, to append this link to every trace it cites. The link applies only when `report.html` was built by the full viewer. Otherwise the citation relies on the verbatim quote and the path `<vN>/traces/<case_id>_rep<k>.json`.